`last_sync_read_sha` holds a commit such as `9fceb02d0ae598e95dc970b74767f19372d61af8`: the one that a plugin marketplace's last synchronization read from its repository. The Claude Enterprise Plugins API does not guarantee that the plugin versions served to members came from this commit. For a marketplace that is not synchronized, the field on the `plugin_marketplace` object is `null`.